# Code review: moving sandboxes to `closed` egress

**Context:** a live self-hosted Claude Managed Agents install on Google Kubernetes Engine. The change edits `cma-values.yaml`, the sandbox chart's values file, so that sandbox pods lose internet access.

```yaml
gke: {dns: nodeLocalCache, kubeDnsUpstreamIP: <address>}
egress:
  mode: closed
  cmaServer:
    pods:
      namespace: cma-server
      matchLabels:
        anthropic.com/role: server
    port: 8400
```

**Comment 1: the server address is missing.** `closed` sandboxes have no DNS, so they need the server's IP. The `cmaServer` part is right. Add the hosts entry so that the whole block reads:

```yaml
egress:
  mode: closed
  closed:
    hosts:
      - name: cma-server.cma-server.svc
        address: 10.96.0.20   # your server's address
  cmaServer:
    pods:
      namespace: cma-server
      matchLabels:
        anthropic.com/role: server
    port: 8400
```

Fill in `address` from `kubectl -n cma-server get svc cma-server -o jsonpath='{.spec.clusterIP}'`. Please check the server values file too. With `earlierNames: true`, the Service is `cma-onprem`, and that name belongs in the command and in `name`.

**Comment 2: NodeLocal DNSCache is in use.** The `gke` line shows it. A `closed` sandbox that can reach a DNS server on its node doesn't start, and the startup checks try NodeLocal DNSCache at `169.254.20.10` on TCP port 53. It can answer at the cluster DNS address as well. Turn it off and update `gke.dns` to match.

**Comment 3: policy labels.** If any network policy gives all pods cluster DNS, exclude pods labeled `anthropic.com/role: sandbox` from it. Otherwise sandbox code can send data out through lookups.

**Comment 4: data loss on rollout.** Because this install already exists, the switch permanently erases `/workspace` for every session, even those that have finished. Let running sessions complete and copy needed files before applying.